# Code review: streaming helpers in a Python service

A pull request added two functions built on the synchronous client of the Anthropic Python SDK.

```python
def answer(client, messages):
    parts = []
    with client.messages.stream(
        max_tokens=1024, messages=messages, model="claude-sonnet-5-6"
    ) as stream:
        for text in stream.text_stream:
            parts.append(text)
    return "".join(parts)


def relay(client, messages, forward):
    with client.messages.stream(
        max_tokens=1024, messages=messages, model="claude-sonnet-5-6"
    ) as stream:
        for event in stream:
            forward(event)
```

**On `answer`.** The manual list duplicates work that the stream already does. `stream.get_final_text()` blocks until the stream has been fully read and returns all `text` content blocks joined together, so the body of the `with` block can be `return stream.get_final_text()`. If a caller later needs the whole `Message` object, `get_final_message()` waits in the same way and returns it. `until_done()` covers the case where the code only has to wait for completion.

**On `relay`.** This function never uses the accumulated message. `client.messages.create(..., stream=True)` is the lighter option: it returns an iterable of the stream's events and uses less memory, chiefly because it skips accumulating a final message object.

```python
def relay(client, messages, forward):
    for event in client.messages.create(
        max_tokens=1024, messages=messages, model="claude-sonnet-5-6", stream=True
    ):
        forward(event)
```

**On cancellation.** The author asked how a stop button would work with `client.messages.stream()`. Leaving the `with` block cancels the stream, so no cleanup call is needed on exit. To end it before that point, call `stream.close()`, which aborts the request.